Is there a way to federate to the Claude API from Idira Secure Workload Access (SWA) without having spiffe-helper write the identity token to a file? Yes, in languages that support it. Your code uses a third-party SPIFFE library to fetch the JWT-SVID (SWA's short-lived identity JWT) from the SWA Agent and holds it in memory. You hand that fetching function to the Anthropic SDK, where it is known as a token provider. Not every language offers this, so check yours first.